Knowing a team's projects, owners and deadlines in advance is what the Claude Marketplace listing for monday claims for that AI workspace's agents. The reason it gives is location: the agents operate in the same place where the customer's work is kept. The listing attributes this to agents working with Claude models, and the product they belong to is monday.